Long Claude Code sessions can carry an avoidable expense: paying to send a finished task to the model again. Anthropic's advice for reducing that cost is to learn the right moment for three commands:

```
/clear
/compact
/rewind
```

The timing of these commands is one of the topics in "Maximizing Value from Claude Code", an on-demand webinar from Anthropic featuring Lydia Hallie.